The API specification behind the Anthropic SDK for TypeScript has gained a new member in one of its union types, and a maintainer asks whether regenerating the code is enough. It may not be. The anthropic-sdk-typescript repository contains hand-written unions that shadow generated ones, and `TracksToolInput` is an example. Its CLAUDE.md says these have to be updated when the spec adds a member, so he checks whether the changed union has a hand-written counterpart and adds the member there.

The same week he copies a small third-party library into the repository and patches it. Code brought in this way is vendored code, and it has a rule too. The file `src/_vendor/<name>/README.md` says where the code came from and what changed locally, so he records both its origin and his patch there.